`location` is a constructor argument of `AnthropicGoogleCloud`, the Anthropic Python SDK client for Claude Models on Google Cloud (Anthropic managed). An example value is `"us-central1"`. It is required only when the client derives its base URL. No environment variable corresponds to it, so it is passed in code:

```python
from anthropic import AnthropicGoogleCloud

client = AnthropicGoogleCloud(
    project="your-gcp-project",
    location="us-central1",
    workspace_id="wrkspc_...",
)
```